The Harvest plugin's listing in the Claude marketplace gives three example requests that a user might make to Claude. They are "what did I work on this week", "start a timer for the Acme redesign" and "invoice the tracked time on the rebrand project". The Acme redesign and the rebrand project are sample project names. The examples cover reviewing time, starting a timer and invoicing tracked work.